# Paired code in anthropic-sdk-python: a comparison

The Anthropic Python SDK has several places where one behaviour exists in more than one variant. Its CLAUDE.md handles each kind differently.

| Variants | Examples | Rule |
| --- | --- | --- |
| Sync and async | `Anthropic` and `AsyncAnthropic`; `BetaFunctionTool` and `BetaAsyncFunctionTool` | Separate classes of the same shape; a fix to one twin goes to the other |
| Stable and beta | `lib/streaming/_messages.py` and `_beta_messages.py`; `resources/messages/` and `resources/beta/messages/` | A fix to one goes to the other |
| `create` and its siblings | `stream`, `parse`, `tool_runner` | Behaviour added to `create`, such as the `DEPRECATED_MODELS` warning, goes on these too |
| Pydantic v1 and v2 | `_compat.py`, `_models.py` | Differences are routed through these modules |

Sync and async code stays in two classes. Contributors share the pure logic and put two thin wrappers over it. A single function that checks `inspect.isawaitable` or a mode flag is ruled out.

Pydantic differences are gathered in one place instead. Code has to work under Pydantic v1, so fields are read with `anthropic._compat.get_model_fields`, and any other v1/v2 difference goes through `_compat.py` or `_models.py`.

Some helpers have no twin at all. One that works only async belongs on the `Async*` resource alone, as `AsyncWork.worker` does, and nobody should add a sync method that casts the client. Async helpers are written with `anyio`, including `anyio.Path` and `anyio.to_thread.run_sync`, so that they work under any event loop the client supports. Calling `asyncio` directly and blocking on `pathlib` I/O are both disallowed.